Reviewing a batch of AI-drafted support replies, a quality analyst named Ifeoma cannot tell which team's instructions produced which draft. She has been guessing from the wording and keeping notes in a spreadsheet.

The routing example in the Claude Cookbook recipe "Basic workflows" (December 19, 2024) uses a simple convention that helps. In this Python sample, a ticket is classified and then answered by one of four specialized route prompts, and the first guideline of every prompt fixes the opening words of the reply:

- billing: `1. Always start with "Billing Support Response:"`
- technical: `1. Always start with "Technical Support Response:"`
- account: `1. Always start with "Account Support Response:"`
- product: `1. Always start with "Product Support Response:"`

With such a rule in each of her own prompts, Ifeoma can read the first line of a draft to see its route. The recipe is a sample implementation, not production code.